A contractor named Benedikt is writing a parser for identity provider records pulled from the Claude API. His first draft treats the key settings as a single string, and he wants a realistic sample to test against.

The sample response of the beta Get Federation Issuer endpoint, `GET /v1/organizations/federation_issuers/{federation_issuer_id}`, shows that `jwks` is a nested object. In that example its `type` is `"discovery"`, accompanied by `ca_cert_pem` and `discovery_base`:

```json
"jwks": {
  "type": "discovery",
  "ca_cert_pem": "ca_cert_pem",
  "discovery_base": "discovery_base"
}
```

The last two values are placeholders that repeat the field names. The `jwks` object sits inside the `BetaFederationIssuer` object, which describes a registered external OIDC identity provider. Benedikt changes his parser to read an object there. For live data he needs an OAuth access token with the `org:admin` scope, since this endpoint does not accept Admin API keys.